**Same error shape, different words?**

*My retry logic has a branch that checks whether the error message contains a particular phrase from OpenAI. Since Claude's OpenAI-compatible endpoint copies OpenAI's errors, I assume that check carries over as is.*

That assumption is only half right. Anthropic's OpenAI SDK compatibility layer, which lets you call the Claude API from an official OpenAI SDK, keeps its error formats consistent with the OpenAI API. The detailed messages inside those errors are a different matter: they are not equivalent to OpenAI's. A phrase your branch expects may not appear in the message Claude's endpoint sends.

Use the message text for logging and debugging only, and take the phrase match out of your control flow. For retry timing, the `retry-after` header is fully supported by the layer.